A studio that makes children's puzzle games runs several projects, and the Claude key handed to its Go hint-writing service is not tied to any single workspace. The developer knows which workspace the hint service belongs to but cannot see where to state it.

For a key that is not scoped to one workspace, the Claude API Go SDK client receives the workspace id as a header when it is created. The header name is `anthropic-workspace-id`, and `option.WithHeader` sets it:

```go
import (
    "github.com/anthropics/anthropic-sdk-go/v2"
    "github.com/anthropics/anthropic-sdk-go/v2/option"
)

client := anthropic.NewClient(option.WithHeader("anthropic-workspace-id", "wrkspc_..."))
```

The developer replaces `"wrkspc_..."` with the studio's actual workspace id. `option.WithHeader` comes from the separate `option` package, so both imports are needed in the file that builds the client.